A plant with no Fusion connection can still get geometry-based hours, provided the geometry estimate is confirmed. Each operation's `features` rows are the starting point, the `Machine classes` table supplies setup hours by machine class, and the tool-change count is multiplied by `Tool change min`, each value labelled with its basis. A process done outside the plant adds nothing to machine time; its lead time is passed to the date check instead. In the Claude for Manufacturing plugin's quote-build skill this method is called the feature path, and it also runs when Fusion is present.